Twenty minutes after the Primary Owner confirmed the change, a care coordinator asks whether she can start using Claude's cloud features with patient records. Her hospital's Claude Enterprise organization has just applied the unified HIPAA configuration.

The answer is not yet. Protected health information (PHI) must stay out of newly covered features until every confirmation check that applies has passed. For cloud features, meaning unified Claude, Claude Code cloud sessions, scheduled tasks in the cloud, and Remote Control, the check has two parts: at least one hour has passed, and an Owner has turned on the specific feature she plans to use. Applying the configuration doesn't turn any cloud feature on by itself. Organization settings > Data and privacy must also show that the unified HIPAA configuration is applied before she brings PHI into that feature.